**Bringing a plugin's config or template into a command**

Deployment settings and report templates that ship with a Claude Code plugin can be read directly into a slash command. One example in the plugin-dev plugin's command-development reference deploys to the environment given as `$1` using a bundled JSON file:

```markdown
---
description: Deploy using plugin configuration
allowed-tools: Read, Bash(*)
---

Configuration: @${CLAUDE_PLUGIN_ROOT}/config/deploy-config.json

Deploy application using the configuration above for $1 environment.
```

Another formats a report on the user's file, `@$1`, after `@${CLAUDE_PLUGIN_ROOT}/templates/api-report.md`. Both rely on the @ file-reference syntax placed in front of `${CLAUDE_PLUGIN_ROOT}`, the plugin directory's absolute path.